The `claude_code.retention_sweep` OpenTelemetry event in Claude Code (v2.1.227 or later) follows the schedule of the retention cleanup sweep, which deletes data older than `cleanupPeriodDays`. The sweep runs in the background no more than once per session, and the event is emitted even when the run deletes nothing. When any session on the same machine ran the sweep in the last 24 hours, Claude Code holds this session's sweep back by at least 10 minutes, so a session that ends before then sends no event. Running `claude -p` with `--bare` skips the sweep entirely and sends no event.